**The `document` block of a deployment's user message**

`document` is a block attribute under `initial_events.user_message.content` in the Anthropic Terraform provider's `anthropic_beta_deployment` data source. It has three read-only attributes. `context` is a string of additional context about the document for the model, `source` is the source of the document data, and `title` is a string with the title of the document.

```text
initial_events.user_message.content.document.context   (String)
initial_events.user_message.content.document.source    (Attributes)
initial_events.user_message.content.document.title     (String)
```